A skill in Claude Code is a packaged set of instructions and helper files that teaches Claude a specific workflow. Examples are generating a PDF report, scaffolding a component or following a deploy runbook. You invoke a skill with `/`, the same way as a built-in command, and skills can also load automatically when they are relevant. The `/skills` command lists the skills available in the current session.